Kwame, a platform engineer, is asked to get a ledger-reconciliation agent running as a headless service for the finance team. He wants to know how few steps it takes and what the tooling does on his behalf.

Claude for Financial Services (anthropics/financial-services) includes a deploy script for Claude Managed Agents. He exports his API key and passes the agent's name:

```bash
export ANTHROPIC_API_KEY=sk-ant-...
scripts/deploy-managed-agent.sh gl-reconciler
```

The script does four things. It resolves file references, uploads skills, creates leaf-worker subagents, and POSTs the orchestrator to `/v1/agents`. Here `gl-reconciler` is the GL Reconciler, the agent that finds breaks, traces root cause and routes for sign-off.

One caution applies: subagent delegation (`callable_agents`) is labeled a Research Preview capability. The per-agent READMEs give security and handoff guidance, so Kwame should read the one for his agent.